Hoping for a one-line rule, a developer at a ferry timetable service notices that the routine access-denied errors in AWS CloudTrail share a string, `Y21lay12YWxpZGF0aW9u`. He proposes hiding every event that contains it.

The string does mark the right events. When Anthropic checks a customer-managed encryption key (CMEK) on Claude Platform or Claude Enterprise, the expected errors carry that value in `requestParameters.encryptionContext.associatedData`. The trouble is that any caller can set it, so his rule could also hide denied calls that never came from Anthropic.

A sound filter requires two more fields to match along with that one. `userIdentity.accountId` must be `915198916910`, and `resources.ARN` must be the key's ARN, in the form `arn:aws:kms:<REGION>:<AWS_ACCOUNT_ID>:key/<KEY_ID>`.